An attached GitHub repository stays within the agent's reach in Claude Managed Agents (beta) even when the environment's network is tightly restricted, and the same holds for attached files and memory stores. Their availability does not depend on the host allowlist of a `limited` cloud environment. That allowlist is `allowed_hosts`, spelled `allowedHosts` in Java and PHP and `AllowedHosts` in C# and Go.